A backend developer at a small logistics firm keeps her team's API work in Postman, and she wants the coding agent she works with to have that API context. Browsing the Claude marketplace, she finds a listing for the Postman connector. Its one-line description matches her goal: "Give API context to your coding agents."

Getting it is done from the listing itself, which has an "Add to Claude" button that opens in a new tab. The listing also explains what sits behind the connector. It says that with Postman's MCP server, a user can prompt AI to automate work across Postman collections, environments, workspaces and more, and it names the individual tools, such as getCollection and getRequest.